**Revoke** is the Claude Console action that permanently ends an App Attest app integration, the registration letting an iOS or macOS app call the Claude API. It is found on the App integrations page (`platform.claude.com/keys/app-integrations`): open the **More actions** menu (three dots) at the end of the integration's row, select **Revoke**, and confirm. The list spans every workspace in the organization, and the **Workspace** filter narrows it to one.